**Does `sessions.create` spin up the sandbox? And which object decides what that sandbox looks like?**

Provisioning happens later than that. Claude Managed Agents (beta) provisions the sandbox when you send a user event to the session. How it gets built comes from the environment, the configuration object for where sessions run, which the session points to through `environment_id`. In the Python SDK, with `agent` created earlier:

```python
environment = client.beta.environments.create(
    name="quickstart-env",
    config={
        "type": "cloud",
        "networking": {"type": "limited", "allow_package_managers": True},
    },
)

session = client.beta.sessions.create(
    agent=agent.id,
    environment_id=environment.id,
    title="Quickstart session",
)
```

A user event sent to this session gets a cloud sandbox with `limited` networking and package managers allowed, because that is what the environment specifies.